How much authentication setup a Ruby client for the Claude API needs depends on the credential. In the simplest case you write `Anthropic::Client.new` and omit `api_key:`, because the Anthropic Ruby SDK defaults to `ENV["ANTHROPIC_API_KEY"]`. A personal key or a service account key whose scope is the organization adds a step: the workspace ID has to be set in a request header, `anthropic-workspace-id`. Workload Identity Federation is available as another way to authenticate.